An app that views Zoom meetings may need only the user's own meetings, or it may need the meetings of all users. Zoom's classic OAuth scopes give each case its own name: "View your meetings" is `meeting:read`, and "View all user meetings" is `meeting:read:admin`. Comparing their associated APIs shows no difference, since both carry an identical set. These descriptions appear in the OAuth reference of the partner-built Zoom plugin for Claude in the anthropics/knowledge-work-plugins repository, which draws them from Zoom's developer documentation.